**Reviewing assertions while grading Agent Skill evals**

Assertion review is a grading principle for Agent Skill evals: examine the assertions themselves, not just the results. Assertions are the verifiable statements that outputs are graded against, and three kinds need fixing for the next iteration:

- **Too easy:** they always pass regardless of skill quality.
- **Too hard:** they always fail even when the output is good.
- **Unverifiable:** they can't be checked from the output alone.